**Q: I've already parsed sweep.jsonl from the Claude Cookbooks latency results. What changes if I load race.jsonl next?**

`race.jsonl` has the same fields as `sweep.jsonl` and adds two. `call_first_visible_secs` gives each model call's seconds to its first text or tool call, measured directly. `first_cache_read` gives the first call's cache read.

The timing method also changes. Seconds in `race.jsonl` are timed by the client that ran the loop, from the start of each request to its last event, so they include the network. In `sweep.jsonl`, `secs` and `call_secs` are instead the service's own timing, less a step that only the test harness adds, plus a fixed 0.13 seconds per call standing in for the network.